**Managed-settings marketplaces that stand from another source**

In Claude Code, a plugin marketplace that managed settings declare can stand from a source other than the declared one. Two conditions prevent it from being taken back. If the declared source is unreachable, the message is `Marketplace "<name>", which managed settings declare, stands from another source and cannot be taken back while its declared source is unreachable`. The same block applies when `installed_plugins.json`, the list of installed plugins, cannot be read.